"As served" is how Anthropic's Claude Haiku comparison on Claude Managed Agents should be read: the two models did not run at equal settings. For the October 7, 2026 runs, Anthropic set effort to `medium` on Claude Haiku 5.5 and sent neither a thinking setting nor an output limit to either model. Thinking therefore followed the settings that Claude Managed Agents keeps for each model. It occurred in 59% of Claude Haiku 5.5 requests and 22% of Claude Haiku 4.5 requests.